**Asking a tenant-wide key who spent what**

A program manager asks Ben for a per-person breakdown of Claude usage. Ben adds `group_by[]=actor` to the query that already gives him totals for all divisions, and the call returns a 400 error.

Ben holds a tenant usage key, a beta feature of Claude for Government that reads usage and estimated cost across a tenant's organizations through the Analytics API. It doesn't return members' names, email addresses, or IDs, and the member parameters `group_by[]=actor`, `actor_ids[]`, and `exclude_deleted_users` return a 400 error.

When a 400 error carries the message `<parameter> is not available to a tenant's key`, there are two fixes. Ben can leave out the parameter and keep tenant-wide figures, as one total or split with `group_by[]=organization_id`. He can also send the request with an organization's key, which is the right key for figures by member, and that is what the manager's breakdown requires.